**Worked Example: Financial and Revenue Data for an Acquisition Target**

Suppose a corporate development (Corp Dev) team requests a profile of a target through the tear-sheet skill in the S&P Global plugin from Anthropic's financial-services repository. The skill's financials query is:

```
[Company] annual income statement revenue gross profit EBITDA operating income net income capex free cash flow R&D expense total debt cash and equivalents last 4 fiscal years
```

Call the returned years 1 through 4, oldest first. The financial summary shows years 2, 3 and 4. Year 1 is never displayed, because its only use is as the base for year 2's year-over-year (YoY) growth. R&D expense appears in the query, and the skill marks it as especially important for this audience, since Corp Dev teams want to understand how the target invests in intellectual property.

The next query covers segments and customers:

```
[Company] revenue by segment business unit last 2 fiscal years key customers end markets customer concentration
```

Two fiscal years are requested because segment YoY growth requires both. If segments come back, Claude is to fill this table in the Revenue Mix & Customer Profile section:

| Segment | Revenue ($M) | % of Total | YoY Growth |
|---|---|---|---|

A qualitative customer analysis of 2-3 sentences goes beneath the table, or replaces it when segments aren't available.

Now suppose the tools also return revenue figures for the target's largest customers. The skill tells Claude to highlight any such data prominently. It ranks customer concentration as the single most important signal in the analysis and asks whether the top 5 customers exceed 30% of revenue, a test that it calls critical for acquisition risk.